No server, only a static page: that is how a knitting-pattern designer wants to try out a stitch-count explainer written with the Claude TypeScript SDK. The call to Claude would leave directly from the browser.

Such a call is a cross-origin (CORS) request, and the Claude API accepts it only when this header is included:

```
anthropic-dangerous-direct-browser-access: true
```

With the TypeScript SDK she doesn't add it by hand. Setting `dangerouslyAllowBrowser` to `true` makes the SDK send it.

Two warnings apply. The key now sits in the page's code, where anyone who uses the page can read it. The header also doesn't guarantee access: organization and workspace settings such as legacy zero data retention (Legacy ZDR) or HIPAA readiness block browser requests regardless, returning a 401 `authentication_error`. For a page her customers use, the Claude call should come from her own back end.